To teach Claude your own way of working, you build a skill folder, compress it into a ZIP file, and upload it as a custom skill. The route depends on your sidebar. Where the sidebar still has Customize, the path is Customize > Skills, the "+" button, "+ Create skill," then "Upload a skill." Otherwise, open "Plugins" from the sidebar (also reachable at claude.ai/plugins), choose "Add" and then "Upload plugin"; the uploaded skill is listed under Your plugins.